The Security posture page in claude.ai (headed Security Center), the Compliance API results endpoint and the Activity Feed are three views of an organization's security controls, and they do not always agree. The cause lies in the endpoint: its response omits some controls and some attestations, which are people's recorded statements about a control. A control or attestation that is absent from the response may therefore still appear on the page or in the feed.